Three 400 errors and one silent drop made up the breaking changes announced on November 9, 2026. The errors came from choosing an advisor outside the two new models when one of them was the advisor tool executor, from using `computer_20251124` anywhere but Amazon Bedrock, and from failing the prefix check while `prefix_mismatch_behavior` was unset. The silent case was thinking blocks removed when a conversation switched to a different model. All four affected migrations from Claude Fable 5.1 to Claude Fable 5.2 or Claude Mythos 5.2.